An escape-room company's puzzle-design agent occasionally exhausts its container's RAM and is killed mid-job. Afterward, files of puzzle solutions linger on a volume that the next designer's job also uses. On normal days the directory is empty between jobs.

Those files are the working copy of a Claude Managed Agents (beta) memory store. In a self-hosted sandbox, the worker process keeps the copy under `/mnt/memory/` while serving a session and deletes it when it finishes with that session. A worker that exits without running its teardown leaves the copy behind.

Three duties fall to the developer: cleaning up leftover copies, setting the permissions on that path, and isolating sessions that share a filesystem. A sweep of stale copies after a crash addresses the first. Giving each session its own filesystem is one way to address the third.